Following a scheduled agent from trigger to finish in Claude Managed Agents (beta) uses separate signals. What the session does after it starts shows up in session events, delivered on the event stream or by webhook. Lifecycle changes of the scheduled deployment arrive as Deployment events, and each scheduled run's result arrives as a Deployment run event. To look up one run's record, take `data.id` from the `deployment_run` webhook event and use it as the path ID in `GET /v1/deployment_runs/{deployment_run_id}`.